After a student submits a quiz, a chemistry homework app on Claude Fable 5.1 must stop offering its `give_hint` tool. The developer's shortcut is to filter that entry out of the `tools` array on the next request, and earlier reasoning stops matching from then on.

The set of tools is part of what preserved thinking records in each `thinking` block's `signature`, so deleting an entry mid-conversation counts as an edit. This is a Tier 2 (fixable) cause with an append-only form. To withdraw the tool, use `tool_removal` and leave the `give_hint` entry in `tools` as it was. The entry stays even though the tool has been withdrawn.

The opposite direction works the same way. When the app later unlocks a `show_solution` tool for review, it should use `tool_addition`, the matching append-only form for adding a tool.